**I run a website. When Claude Code fetches one of my pages, can I actually tell that it's Claude Code?**

Yes, starting with Claude Code 2.1.83. That version changed the `WebFetch` tool, which Claude Code uses to retrieve web pages, so that it identifies itself as `Claude-User`. Anthropic's changelog gives the reason: site operators can recognize Claude Code traffic and allowlist it via `robots.txt`. The exact string to look for, and the one to use when you allowlist the traffic, is `Claude-User`. The change was listed as an improvement to `WebFetch` in the 2.1.83 release.